`inline` JWKS keys on a Claude Workload Identity Federation (WIF) issuer are keys you pasted in, and keeping them current is your responsibility. Whenever the Kubernetes cluster rotates its service account signing key, the federation issuer has to be updated with the new JWKS. This happens rarely, typically only during cluster upgrades. Between the rotation and your update, token exchanges are rejected with a signature error.